**Do I paste the full tunnel URL somewhere in the Claude Console, or how does an agent get attached to my private server?**

You choose the tunnel and fill in two fields. For MCP tunnels on Claude Platform (research preview), the steps are:

1. Open Sessions at `platform.claude.com/sessions` and click **Create session**.
2. In the **Agent** dropdown, pick **Create new agent**, name it, and keep the prefilled model.
3. Under **MCP servers**, click **MCP server** and select your tunnel.
4. Enter **Subdomain** and **Path**. The quickstart's sample server uses `echo` and `mcp`, matching `https://echo.<your-tunnel-domain>/mcp`.
5. Select an environment and click **Create session**.

At the last step, a warning may say that the environment blocks MCP servers. The Console guidance titled "Use the tunnel in an agent" covers that case.